**Chart data in earnings-preview-single**

The earnings-preview-single skill in the S&P Global plugin of Anthropic's financial-services repository requires that charts use real data. Its guideline reads: "Every chart populated with actual MCP data. Never fabricate." MCP data here means results returned by the skill's only two permitted data sources, the S&P Global MCP (`kfinance`) and the Kensho Grounding MCP (`search`). The rule covers every chart in the HTML earnings report.